Claude's machine-readable marks, which are text watermarks and Content Credentials (C2PA) on files, apply to output from supported models across Claude Platform (API), Claude, Claude Code, Claude Cowork, and Claude Tag. Although the commitments come from the EU AI Act's Code of Practice, the marks are not limited to the EU: they apply wherever Claude is offered, worldwide. One exception holds, in that some platforms or features may not support certain marking types.